Does a given material contract need the counterparty's consent before an M&A deal can close? The answer turns on that contract's own anti-assignment wording and on the governing law's default rules, so it has to be worked out contract by contract. This is the position taken by the closing-checklist skill of the corporate-legal plugin in Anthropic's claude-for-legal repository, whose instruction to Claude reads: "Research the applicable rule per contract rather than assuming a default."